Renata owns a twelve-person IT services firm that has sold only to private companies. She wants to start selling to government agencies and would like Claude to help across the whole cycle: researching buyers, deciding what to pursue, setting prices and writing responses.

GovTribe is a plugin built for that range of work. It is listed in the Claude marketplace on claude.com, and its listing describes it as "Government contracting research, capture, pricing, and proposal workflows using the GovTribe MCP server." Capture here refers to assessing opportunities and deciding whether to pursue them. The four areas in that description line up with Renata's four needs, and the workflows run using the GovTribe MCP server. To get it, she opens the listing at https://claude.com/marketplace/plugins/govtribe-govtribe and selects "Add to Claude," a link that opens in a new tab.